A publisher needs summaries of an archive of independent articles, far more text than any context window holds, and running a frontier Claude model over all of it looks expensive.

This is the case for the orchestrator pattern: a frontier model plans and delegates bulk work to cheaper workers. It buys something only when there are many independent pieces to hand off, ideally too many for one context window.

In Anthropic's measurements, on work larger than any context window the orchestrator cost about half as much as the frontier model solo, for a lower score. On routine search work it paid as tail insurance, at about half the average cost and less still at the expensive tail, but the result reversed on the harder full set. The publisher should validate it as an architecture change, comparing score and cost per task against the frontier model alone.